**I'm auditing a repo I inherited. The `ant apply` plan is so short that I can't tell which Claude resources are already in sync. Can I get more out of it?**

Add `--verbose`, or its short form `-v`. The flag expands the plan in two ways: it shows the resources that are unchanged, and it shows full field values. To look around without touching anything, combine it with `--dry-run`, which prints the plan and exits without applying or writing the lockfile, `claude-lock.json`:

```bash
ant apply --dry-run --verbose .
```

In an interactive run, you can also answer `d` at the confirmation prompt. That shows the fields of each new resource, or a field-by-field diff of each update, before you approve.